**Q: Once `StopRecording()` succeeds in the Zoom Meeting SDK on Windows, the file is done and I can tear down the SDK, correct?**

No. After `StopRecording()`, Zoom's `zTscoder.exe` encoder converts the local recording to MP4, and the app must wait for it to finish. The integration example in the partner-built Zoom plugin (Anthropic's knowledge-work-plugins repository) checks once per second until the process is gone, handles the file, and only afterwards destroys the services and calls `CleanUPSDK()`. Below, `encoderProcess` holds `L"zTscoder.exe"`, `IsProcessRunning` is the example's process-lookup helper, and `encoderHasStarted` was set when the encoder first appeared.

```cpp
while (encoderHasStarted && !encoderFinished) {
    if (!IsProcessRunning(encoderProcess)) {
        encoderFinished = true;
        processRecordingFile();
    }
    Sleep(1000);  // Check every second
}

if (meetingService) DestroyMeetingService(meetingService);
if (authService) DestroyAuthService(authService);
CleanUPSDK();
```